No requirement to run tools on your own infrastructure means no reason to host anything. An agent in that position should use the default cloud environment of Claude Managed Agents (beta), where Anthropic runs the sandbox, the isolated workspace for commands and files. The same advice covers newcomers and undecided teams. Once tools must execute on infrastructure under your control, the answer changes to a self-hosted sandbox, in which your own worker program carries out the calls.